A freelance developer named Tomasz is building a tool that turns a plumber's rough job notes into tidy customer summaries with the Claude API. His instruction is a single paragraph in which the notes, the rules and the desired tone all run together, and the replies often miss what he meant.

What he needs is prompt engineering, the toolkit for crafting effective prompts for Claude. Two of its techniques apply directly to his case: structuring the prompt with XML tags and multishot prompting, and many other best practices sit alongside them. Their shared purpose is to help Claude understand exactly what is being asked and how it should respond.

Tomasz can rework his paragraph with these techniques, since his difficulty lies in how the request is written.